**What the completion executor does not run**

The completion executor of an Anthropic Java SDK client normally runs callbacks chained onto the future of an async Claude API call. Three cases fall outside it:

- A callback added after the future has completed runs on the thread that adds it.
- Methods with an `Async` suffix, such as `thenApplyAsync`, don't use the completion executor.
- Handlers for async streams run on the `streamHandlerExecutor`.